A tabletop-campaign journaling app has one MCP server for lore and another for maps, and its developer prefers one-word labels in the forwarding table. She is configuring the MCP tunnel proxy for MCP tunnels on Claude Platform (research preview).

The `routes` field accepts two kinds of key: a full hostname or a bare subdomain. Short keys work only when `tunnel_domain`, the base domain assigned to the tunnel, is set, because route lookup strips that suffix from incoming hostnames:

```yaml
tunnel_domain: <tunnel-domain>
routes:
  lore: http://10.2.0.11:8080
  maps: http://10.2.0.12:8080
```

With `tunnel_domain` empty, `lore` and `maps` would have to be rewritten as exact full hostnames. The shape matters as well: `routes` is a flat string map (`map[string]string`), not a list, so each key points straight to its upstream URL.